**Q: I annotated all my Managed Agents list helpers with `SyncPageCursor`, figuring every beta list uses it. Is that correct for sessions too?**

It's wrong for the list of sessions itself. In the Anthropic Python SDK, `client.beta.sessions.list(**params)` sends GET `/v1/sessions` and its return type is `SyncBidirectionalPageCursor[BetaManagedAgentsSession]`, a different page class.

Your annotation does hold for the neighboring beta lists. Session events, session resources, session threads, environment work items and deployments all come back as `SyncPageCursor`. Listing sessions needs the bidirectional type, while listing the things inside a session uses the plain cursor type.

```python
sessions = client.beta.sessions.list()                 # SyncBidirectionalPageCursor
events = client.beta.sessions.events.list(session_id)  # SyncPageCursor
deployments = client.beta.deployments.list()           # SyncPageCursor
```